Getting GitHub activity into the Claude Code analytics dashboard begins on GitHub, where the organization's account needs the Claude GitHub App from github.com/apps/claude. An Owner or Primary Owner of the Team or Enterprise plan then visits claude.ai/admin-settings/claude-code (Organization settings > Claude Code), makes sure that Claude Code analytics is enabled, switches on GitHub analytics, and picks one or more GitHub organizations to compare. This turns on contribution metrics, a public beta feature that needs GitHub Cloud and is unavailable to Console users or where zero data retention (ZDR) is enabled for Claude Code.